The Claude Agent SDK Excel Demo, Anthropic's Electron spreadsheet app for local development only, is installed in four steps: clone the repository, install dependencies, configure an Anthropic API key, and start the app. The key is set through the `ANTHROPIC_API_KEY` environment variable, or the app prompts for it on first run. Bun users substitute `bun install` and `bun start` for the npm commands.

```bash
git clone https://github.com/anthropics/sdk-demos.git
cd sdk-demos/excel-demo
npm install
npm start
```